# Worked Example: Tracing a Mismatch with nav-tieout

The nav-tieout skill, part of the statement-auditor plugin in Anthropic's anthropics/financial-services repository, tests a limited partner (LP) statement against the fund's net asset value (NAV) pack. It has Claude rebuild the LP's capital account with this formula, where P&L means profit and loss and LP% is the LP's percentage share:

```
Beginning capital (prior statement ending)
  + Contributions (capital calls paid this period)
  − Distributions (cash + in-kind)
  + Allocated net income / (loss)
      = LP% × (realized + unrealized P&L − management fee − fund expenses)
  − Carried interest allocation (if crystallized this period)
Ending capital
```

The account opens at the prior statement's ending figure, rises by capital calls paid, falls by cash and in-kind distributions, and takes in the allocated income or loss. Carried interest comes off only when it crystallized in the period.

The allocation line is where LP% enters. Realized and unrealized P&L are added together, the management fee and fund expenses are deducted, and the remainder is multiplied by the LP's percentage.

Claude then checks each statement line against its recomputed value at a tolerance of `0.01` and names the input behind every mismatch. The skill's sample note reads: "allocated P&L differs — statement used 12.40% ownership, NAV pack shows 12.38% after the Q1 transfer".

That note does three things. It identifies the line that disagrees, which is allocated P&L. It isolates the input responsible, which is the ownership percentage, and gives both values. It also records that the NAV pack's 12.38% reflects the Q1 transfer. Since the percentage multiplies the net P&L figure in the formula, a statement built on 12.40% yields a different allocation from one built on 12.38%.